# Trusting an OpenID Connect issuer on a self-hosted Claude Managed Agents server

A self-hosted Claude Managed Agents server supports single sign-on by accepting tokens from OpenID Connect issuers, the identity providers that sign tokens for callers. Access to the self-hosted product is requested through your Anthropic account team.

The trusted issuers are listed in `auth.issuers`. This setting has no default and no environment variable, so it can be written only in the server's YAML settings file: `compose.config.yaml` with Docker Compose, or the `server.config` value of the server Helm chart on Kubernetes.

```yaml
auth:
  issuers:
    - name: corp-sso
      issuer_url: https://login.example.com
      audiences:
        - cma-server
      roles:
        - group: platform-team
          role: developer
```

Three fields are required in every entry.

`name` is a label. It identifies the issuer in log lines, and the server also stores it as part of the creator of each resource.

`issuer_url` is the issuer's URL, written exactly as it appears in the `iss` claim of the tokens. The server fetches signing keys from this host and from the `jwks_uri` host that the issuer's discovery document names. A network that restricts outbound traffic has to admit both.

`audiences` holds the values that a token's `aud` claim can carry. Listing an application's client ID makes the server accept tokens that the application already holds. That is appropriate only when those tokens go nowhere else, since anyone holding one is accepted.

An entry also needs a way to assign a role: `roles`, `default_role`, or both. The example maps one group through `roles` and omits `default_role`, which is the role given to a caller whose groups match no `roles` entry. A default belongs in the entry only when every person able to get a token for the audience should have access.